Processes that an agent leaves running end together with their sandbox after about 5 idle minutes once a Kubernetes deployment of self-hosted Claude Managed Agents moves past release 0.15.0. Deployments whose agents work this way can bring back the earlier 30-minute default. Edit each sandbox values file, such as `cma-values.yaml`, and give `sandbox.idleTimeout` the value `30m`.